**I keep track of updates in the claude.com changelog by their product and feature labels. How was the change that lets recipients export shared Claude Docs categorized?**

The claude.com changelog listed it under the product Claude and the feature Artifacts. The entry is dated December 2, 2026, and its title is "People you share Claude Docs with can now export them". Although the update concerns Claude Docs, the feature label on the entry reads Artifacts. The entry reported that viewers, commenters, editors and people invited from outside an organization could now export most docs shared with them.